Tracing one ancestor in a genealogy app took Claude several record lookups and then a long write-up passed to a save tool. Two complaints reached the developer in mid-2025: the agent should weigh each record before picking the next archive, and the write-up should appear on screen as it was produced.

Two separate Claude API betas matched these complaints, each with its own beta header:

- Interleaved thinking launched on May 22, 2025. It enabled Claude to think in between tool calls and was switched on with `interleaved-thinking-2025-05-14`.
- Fine-grained tool streaming launched on June 11, 2025. It enabled Claude to stream tool use parameters without buffering or JSON validation and was switched on with `fine-grained-tool-streaming-2025-05-14`.

Both header values end in `2025-05-14`, although the launch dates differ. Parameters streamed under the second beta were not validated as JSON.